**Q: I'd assume the Zoom plugin's Windows screen share sample keeps its subscriptions keyed by user, one entry per person sharing. Correct?**

No, it keys them by share action. In the Zoom Video SDK, an `IZoomVideoSDKShareAction` represents one specific share stream, and the guide notes that a user can have several active at once. The `ScreenShareManager` example in the partner-built Zoom plugin (Anthropic's knowledge-work-plugins repository) stores each active share in a struct kept in a `std::vector`:

```cpp
struct ShareSubscription {
    IZoomVideoSDKShareAction* action;
    IZoomVideoSDKUser* user;
    ZoomVideoSDKShareType type;
    bool isSubscribed;
};
std::vector<ShareSubscription> activeSubscriptions_;
```

The user pointer is recorded, but lookups compare the action pointer. `FindSubscription` loops until `sub.action == action`, and `RemoveSubscription` uses `std::remove_if` with `erase` on the same comparison.